Instruction layers in Claude Tag are the four kinds of direction that can apply to Claude in a Slack channel. Custom instructions are standing guidance set per scope (**Slack**, workspace or channel). Bundle instructions are written by an Owner or a Claude Tag admin in the **Instructions** section of the bundle's page, and they apply wherever the bundle applies. Channel memory is written by anyone in the channel by telling Claude to remember. The task prompt is the requester's message itself.